# Specification: operator messages for failed EFS attach requests

An internal tool attaches customer-owned Google Cloud Storage buckets to workspaces through the Admin API for Enterprise Frontier Safeguards (EFS, in beta). This spec sets what the tool tells its operator when an attach fails.

**Inputs.** The tool reads `error.details.error_code` and always displays the `message`. For every code below, the failed request changed nothing, except for any saved changes that the `message` lists.

| Code | Text shown to the operator |
| --- | --- |
| `storage_verification_failed` | Follow the items in `error.details.failed_checks`. Contact the Anthropic account team before registering another bucket. |
| `storage_not_attachable` | Activate the bucket, or fix `external_storage_id` so that it names External Storage in this organization, then resend. If the message states another reason, contact the account team. |
| `storage_profile_mismatch` | Bucket and workspace must share one user profile, or both have none. Follow the message. |
| `human_review_on_with_external_storage` | Include `human_review` with type `disabled` in the attach request. |
| `approval_required` | Obtain Anthropic's approval to turn Anthropic Human Review off. |
| `workspace_policy_violation` | The organization's policy blocks this request, perhaps by requiring Anthropic Human Review. Change the policy first. |
| `baa_confirmation_required` | The organization has a Business Associate Agreement (BAA). Turn on EFS in the Claude Console and select the checkbox about protected health information. |

**Constraint.** The tool never registers a new bucket automatically after `storage_verification_failed`. The Claude Console has a matching rule: when Anthropic refuses a bucket at save time, the account team is contacted before another bucket is connected.